# How to use Claude Desktop on 3P with a proxy that requires credentials

Claude Desktop on 3P has no interactive proxy sign-in. The app window, the agent (the Claude Code engine that runs sessions) and the built-in GitHub connector's server are all unable to prompt for a proxy username and password, so their requests fail. The connector's server is given the proxy's address without any credential, which means a proxy that signs devices in with NTLM or Kerberos rejects it as well.

1. On the device, run a local forwarding proxy that authenticates to the corporate proxy. Cntlm and Px are two examples.
2. Point Claude Desktop at the local proxy, either through the OS proxy settings or through the `egressProxyUrl` managed configuration key.
3. If you chose the key, which needs Claude Desktop 1.44121.1 or later, deploy it and then quit and reopen the app, because the key is read once at launch. On macOS it goes in the `com.anthropic.claudefordesktop` payload. Replace the sample URL with the local proxy's address:

```xml
<key>egressProxyUrl</key>
<string>http://proxy.example.com:8080</string>
```

The OS route reaches the agent indirectly, as the agent does not read OS settings. When a session starts, the app asks the OS which proxy applies to the inference endpoint: your gateway URL, or the provider endpoint for Google Cloud's Agent Platform, Amazon Bedrock or Microsoft Foundry. The one proxy in the answer is passed along as `HTTPS_PROXY` and `HTTP_PROXY`, and `NO_PROXY` is set to `localhost,127.0.0.1,::1,.local`. Make sure the OS names the local proxy for that endpoint.